**`configs` turns `file_upload` on, but grants no files**

`configs` is the browser toolset option (beta, Anthropic Python and TypeScript SDKs) where a member such as `file_upload` is enabled, for example with `configs={"file_upload": {"enabled": True}}` in Python. That setting alone doesn't produce working uploads. As long as no `file_policy` (TypeScript: `filePolicy`) is passed, the SDK rejects each upload that supplies a path or a document ID. The shipped policies are `BetaLocalFilePolicy` for Python and `BetaNodeFilePolicy` for TypeScript, and both apply only to a browser sharing the SDK process's filesystem.